**If I have Claude try out my Perspective AI study with AI participants instead of real customers, does that use anything up?**

It does. In Perspective AI, tests with AI participants use workspace credits. The Claude marketplace listing for the connector states this alongside its description of what Claude can change in your account. Because Claude works inside the Perspective AI workspaces you already have access to, keep the credit use in mind when you ask Claude to run a test of an interview study with AI participants.